Brewers at a craft brewery ask Claude in Slack about batch schedules, and the developer wants the recipe repository, the supplier's website and a note about tank naming to travel together under one label instead of being tracked piece by piece.

Claude Tag has an object for this called a Bundle. It is a named set of access, such as connectors, repositories, plugins, credentials and domains, and it can optionally hold instructions for Claude. The brewery could name one "Cellar tools" and put the tank naming note in its instructions.

Attaching the Bundle to a Slack channel or a Slack workspace lets Claude work with the team's tools there. Every such attachment is a Bundle target, so attaching "Cellar tools" to two channels produces two targets. Attachments can be made through the Claude Tag API, which is in beta and available only to Claude Enterprise organizations.